**Exercise with solution: planning an extra install of a Claude Enterprise MCP tunnel**

*Situation.* A tunnel stack already runs two pods in the `mcp-tunnel` namespace. You are adding a second Helm install of the same tunnel on that cluster, with the chart's egress policy enabled. One routed MCP server will run in the new release's namespace and another at `10.0.12.7:9000`. Both require OAuth, and their authorization server is inside your network.

*Questions.* (a) What name does the install get? (b) How many pods? (c) Does the authorization server need a route? (d) Which MCP servers go under `networkPolicy.egress.mcpServers`?

*Solution.*

(a) A new name that contains `mcp-tunnel`, such as `mcp-tunnel-b`. Because a stack occupies the `mcp-tunnel` namespace, reusing the name could replace it. The new name serves as the namespace and appears in every command for this install.

(b) One. Each pod runs a tunnel client, and all installs together are limited to three. The tunnel ID, domain, and routes stay the same as in the first install, and the default of 2 is overridden:

```yaml
gateway:
  replicaCount: 1
```

(c) Yes. OAuth sign-in through the tunnel needs a route to the authorization server when that server is inside your network, and likewise when its source-IP allowlist blocks Anthropic. Apart from it, routes may lead only to MCP servers that require OAuth. Since installs of one tunnel share their routes, both installs carry this route.

(d) Both. Adding `{cidr: 10.0.12.7/32, port: 9000}` as the first entry ends the default rule that allowed pods in the release's namespace, so the server there needs its own entry, in the form `{labels: {app: docs-mcp}, namespace: mcp-tunnel-b, port: 8080}`.